**Q: Does every person in our channel have to connect tools and write instructions for Claude on their own?**

No. In Claude Tag, channel setup is done once and serves everyone in the channel. The tools connected to a channel work for all its members, and so do the channel's instructions and its routines.

The effort adds up over time: each addition makes the next request shorter and the result better. This shared setup is one of the things a public channel gives you that a direct message cannot, and it is one reason to choose the public channel when a request fits more than one place. To see what is available in a given channel, ask Claude there: "what can you access from here?"